**How dictation works on the Claude mobile apps**

Dictation is a feature of the Claude mobile apps that lets a person speak a prompt to Claude instead of typing it. The app takes the spoken words and converts them to text. That text is what Claude receives, and it prompts Claude exactly as a typed message would.

Two kinds of data come into existence during this process, and Anthropic treats them differently on its consumer products such as Claude Free, Pro and Max.

The first is the audio recording of the person's speech. Once the speech has been converted to text, Anthropic deletes the recording.

The second is the transcribed text. Because it serves as the prompt, it is part of the chat, and the text of the chat is kept in accordance with Anthropic's retention periods. Deleting the audio does not remove the words that were spoken from the conversation.

Consider a Claude Pro subscriber who dictates, "Suggest three dinners I can make with rice, eggs and spinach." The sentence is transcribed, Claude is prompted with the text, and the recording of the subscriber's voice is deleted. The written sentence about rice, eggs and spinach stays in the chat and follows the same retention periods that apply to chat text.

This description holds for the consumer products. Commercial products such as Claude for Work and the Anthropic API are covered by separate documentation.